**`BetaDreamModelConfig`**

`BetaDreamModelConfig` is the object in the Claude API's beta Dreams feature that describes the model running a dream, an asynchronous job that reorganizes a memory store using past sessions. The model comes from the request that created the dream, and the dream uses it for all of its work. Responses always give the model as an object, even if the request gave only a model ID.